In a tool loop on the Claude API, the request that delivers tool results must carry more than the results. Claude's reasoning from the turn still under way has to come along in full, with no block left out. The way to satisfy this is to append the previous response's entire `content`, unmodified, to `messages` as one assistant message. Doing so returns all the thinking blocks of that turn.